The Messages API is the single API listed for Claude's search results feature on Microsoft Foundry, Claude Models on Google Cloud (Google managed), Amazon Bedrock and Amazon Bedrock (bedrock-runtime). Through it, all models on those platforms can receive `search_result` blocks, which hold your text plus a source and title for citation. Managed Agents appears for this feature only on the Claude API, Claude Platform on AWS and Claude Models on Google Cloud (Anthropic managed).